**Prompt caching is enabled on our Claude agent. How do I tell whether it's working well or just technically on?**

Measure what share of your input tokens is read from the cache, then compare with these reference points from Anthropic. Over a full day of real traffic, agent loops read a median 84% of their input from the cache. The top 10% of loops, coding or not, read 94% or more. Deep into a task, a well-built loop pays full price on under 1% of its input.

The warning line is about 80%. A share below that is a reason to look for something breaking the cache. These figures describe agent loops and are directional, not guarantees.